**The Claude Code entry in macOS privacy lists**

The entry for Claude Code background sessions in the macOS Files and Folders list or Full Disk Access list can go by several names. It may be called Claude Code, or it may carry the path or file name of the `claude` binary. That file name can be a version number such as `2.1.316`. If `Operation not permitted` returns after Claude Code updates, check the list for a new entry, such as one named for the new version, and grant it access if it is there. Background sessions belong to agent view, a research preview.